`list_campaigns`, `get_campaign_stats` and `get_campaign_messages` are the three campaign tools in the La Growth Machine extension for Claude. La Growth Machine (LGM) is a multichannel sales outreach platform, and these tools appear in the tool list of its Claude marketplace listing, which says that the extension lets Claude list campaigns and analyze performance.